A product manager for a Claude-powered real-estate listing writer keeps asking the developer two things: what the "quality" number means, and how the tuning effort is going. The developer answers by pasting fragments of chat history.

The working directory of the `/claude-api hillclimb` loop (change the app, rerun a fixed eval, repeat) already has a file for each question. Three files sit at its top level, by default in `.claude/hillclimb/<flow>/`:

- `_state.json` holds the loop state plus the report config.
- `metrics.md` is a free-text markdown rubric of what each metric means, and the full viewer renders it.
- `narrative.md` is a model-authored running executive summary, rewritten after every round.

The manager can open `metrics.md` for the definition of quality and `narrative.md` for progress as of the latest round.